Mei teaches an introductory programming course and uses a Python script in which Claude inspects student submissions. On a few broken projects the agent keeps working round after round, and she has wrapped her message loop in a homemade counter that breaks out after a while.

The Python Agent SDK has a built-in cap. `max_turns` in `ClaudeAgentOptions` sets the maximum number of agentic turns. Its type is `int | None`, and the default is `None`.

```python
import asyncio
from claude_agent_sdk import query, ClaudeAgentOptions


async def main():
    options = ClaudeAgentOptions(max_turns=10)
    async for message in query(prompt="Review this submission", options=options):
        print(message)


asyncio.run(main())
```

Mei drops her counter and passes `max_turns=10`. The value counts turns rather than dollars; a spending limit is a separate option, `max_budget_usd`.